**I run Claude Code from `packages/api/`. Which skills can it see?**

The set depends on your starting directory. Launched from a subdirectory like `packages/api/`, Claude Code has these skills in scope:

- those defined in `packages/api/` itself
- those in each parent directory, all the way up to the repository root
- user-level and enterprise-level skills

If you also want the skills of a sibling package, add that directory with the `--add-dir` flag, which grants access to its files and loads its skills as well:

```bash
claude --add-dir ../shared
```

With that command run from `packages/api/`, skills under `packages/shared/.claude/skills/` join the list that Claude chooses from.